**`audience: https://api.anthropic.com` in an EKS token projection**

The `audience` field of a `serviceAccountToken` projection sets the token's `aud` claim. For Workload Identity Federation with the Claude API, an EKS pod needs a dedicated token with the Anthropic audience. The default token from IAM roles for service accounts (IRSA) has the audience `sts.amazonaws.com` and should not be reused. An `aud` that differs from the federation rule is the most common EKS-side reason an exchange fails.

```yaml
- serviceAccountToken:
    audience: https://api.anthropic.com
    expirationSeconds: 600
    path: token
```